The Meeting.ai listing in the Claude marketplace makes a claim about why meeting notes are useful to Claude. According to the listing, when Claude has a user's meeting notes as context, it can get tasks done accurately on the basis of what was decided in those meetings. The Meeting.ai connector supplies that context by linking Claude to the user's Meeting.ai account.